The trace URL of a Claude Managed Agents session follows the pattern `https://platform.claude.com/workspaces/default/agents/sessions/{session_id}`. Two parts of it vary. The final segment is the session's ID. The segment `default` is correct only for an API key in the Default workspace, and a key from any other workspace needs that workspace's ID there instead. In PHP the link can be printed right after the session is created.

```php
echo "Trace: https://platform.claude.com/workspaces/default/agents/sessions/{$session->id}\n";
```